**A reasoning setting that works on one model and fails on another**

Reusing one request body across several Claude models can give mixed results: one model accepts the reasoning configuration and another returns an `invalid_request_error`. The cause is that Claude models handle reasoning values differently. Before sending a value, a developer can look up the target model in the Models API and check `capabilities.thinking.types` for what it takes. The part of the Claude API request that holds this configuration, including the `display` option for how much reasoning is shown, is the `thinking` field.